The Google Cloud project and the AWS account are the units that you link to your Anthropic organization for two cloud platforms. The project covers Claude Models on Google Cloud (Google managed), and the account covers Amazon Bedrock. Either one becomes a linked cloud account after an admin runs a short setup in your cloud and Anthropic's Verification Portal checks the result. Sending user profile IDs from Amazon Bedrock or from the Google managed platform is one of the reasons to create such a link.